The one IT person at a small architecture studio gets a request: staff want to mark up PDFs with Claude. He needs to know whether he must obtain credentials, set up a hosted service or start something by hand every morning.

With the PDF Viewer plugin from Anthropic's anthropics/knowledge-work-plugins repository, he has to do none of these. The plugin works through a local MCP server, a program that runs on the user's own machine and does the plugin's PDF work. The package is `@modelcontextprotocol/server-pdf`, and it runs via `npx`. No API keys or remote services are needed, and the PDF server starts automatically when the plugin loads.

What he does need to check is the requirements: Node.js >= 18, and internet access for opening remote PDFs such as those from arXiv.